Which version numbers belong together? That question stalls a developer on a city transit timetable assistant written in Java. The project depends on `com.anthropic:anthropic-java` and on `anthropic-java-foundry`, and the goal is Claude API version `2026-10-21`.

One number covers both. Version 3.0.0 of `com.anthropic:anthropic-java` is the first Java SDK release to use `2026-10-21`, and version 3.0.0 of each companion artifact goes with it:

- `anthropic-java-bedrock`
- `anthropic-java-vertex`
- `anthropic-java-aws`
- `anthropic-java-foundry`
- `anthropic-java-google-cloud`
- `anthropic-java-mcp`

The developer sets the main artifact and `anthropic-java-foundry` to 3.0.0 in the same upgrade, and would do likewise for any other listed artifact in use. Calls to Claude models numbered 4.6 or lower on Amazon Bedrock are excluded: they remain on today's SDK version until they switch to a Claude 4.7 or later model.